To see what an organization setting was just before a change and what it became just after, compare two fields in the Claude Compliance API: `previous_value` for the earlier state and `current_value` for the later one. Code that reads them has to allow for either field being absent or null. The pair sits next to a `type` field that identifies which setting changed, and together they form one entry of an `updates` array. That array belongs to the `ClaudeOrganizationSettingsUpdated` activity, which the endpoint `GET /v1/compliance/activities` lists.